`sandbox.excludedCommands` in Claude Code lists patterns for commands that run outside the Bash sandbox, but a match doesn't guarantee an unsandboxed run. Some forms of a matching command can stay sandboxed. One example is a command chained after another command with `&&`. With the pattern `docker compose *`, a `docker compose` call placed after `&&` can still be subject to the sandbox's limits on writes and network connections.